**How much time does Uptycs say its Claude-based assistant saves?**

Uptycs puts it as turning hours of manual analysis into minutes. The claim appears in its listing in Anthropic's Powered by Claude directory, where the company presents its Claude-powered AI security assistant and says: "Security teams detect threats faster, investigate deeper, and respond confidently—transforming hours of manual analysis into minutes." So the listing promises three benefits for security teams, namely quicker threat detection, deeper investigation and confident response, along with the time saving. These are the vendor's own claims about its product.